The PHP backend of a parking permit portal matches on error message text to decide how badly an agent session has failed. The developer wants a field to test.

In Claude Managed Agents (beta), read the retry status on each `session.error` event. When `retry_status` has the type `exhausted`, the event is an `exhausted` error. PHP and Java spell the field `retryStatus`, and C# and Go spell it `RetryStatus`.

With async tools, where the agent works through scripts, that type doesn't settle what happens next. Many such errors are stops, and after most stops scripts stay open. Others aren't stops: the server ends the thread's scripts and closes their calls. An example is an `exhausted` error that occurs because the thread isn't allowed to run or to use its model. The portal shouldn't assume from `retryStatus` alone that scripts survived.